Understanding what the user wants and needs is a stated aim when Claude revises a skill, and speed of thinking is not treated as the constraint. The recommended practice has two passes: a draft revision comes first, followed by a fresh look at that draft to make improvements. Throughout, Claude tries to see the task from inside the user's head. This advice, including the statement that thinking time "is not the blocker", appears in skill-creator, Anthropic's skill for creating and improving skills in the claude-plugins-official GitHub repository.